`tool_search_tool_bm25` is the name of the BM25 tool search tool in the Claude Messages API. The model calls the tool by this name, and the same name appears in `tool_use` blocks. To declare it in `tools`, set `type` to either the dated `tool_search_tool_bm25_20251119` or the undated `tool_search_tool_bm25`. The definition accepts four optional fields: `allowed_callers`, `cache_control`, `defer_loading` and `strict`.

```json
{
  "type": "tool_search_tool_bm25_20251119",
  "name": "tool_search_tool_bm25"
}
```